Five addresses sit in the draft network list for a pet-food subscription's support agent: one each for the attached product spreadsheet, the saved customer-tone notes, an attached code repository, the orders system and the help center. The developer added them all for fear of breaking something.

Four can go. In a Claude Managed Agents (beta) cloud environment with `limited` networking, `allowed_hosts` names the hosts that are opened to the sandbox. Files, memory stores and GitHub repositories that you attach stay available to the agent whatever that list contains. Work that your own application runs needs no host either, and here the subscription app performs the order lookup.

What remains is the help center, which the agent reads with `web_fetch`. In Python, the networking part of the environment's `config` becomes:

```python
"networking": {
    "type": "limited",
    "allowed_hosts": ["help.example.com"],
},
```